**Will 847 rows returned to Claude's script fill up the context?**

*I've always assumed anything in a `tool_result` lands in Claude's context window and shows up as input tokens.*

That assumption doesn't hold for programmatic tool calling on the Claude API, where Claude's code calls your tool from a code execution container (`code_execution_20260120` or later). Those results go to the running code. They are not added to Claude's context and do not count toward input/output token usage. What enters the context is the final code output:

```json
{
  "type": "code_execution_tool_result",
  "tool_use_id": "srvtoolu_xyz789",
  "content": {
    "type": "code_execution_result",
    "stdout": "Analysis complete. Top 5 customers identified from 847 total records.",
    "stderr": "",
    "return_code": 0,
    "content": []
  }
}
```

Only this final code execution result and Claude's response are counted, so the 847 rows stay outside both the context and the token count.